**My parser looks for a tool call named "computer" in Claude's response and never finds one. I'm on `computer_toolset_20260801`. What should it match instead?**

Match on two fields. With the `computer_toolset_20260801` toolset in the Claude Messages API, the `name` of each `tool_use` block is the individual member tool, for instance `screenshot`, `left_click` or `type`. The word `computer` appears in a separate field, `toolset_name`. A call looks like this:

```json
{
  "type": "tool_use",
  "id": "toolu_01WkoTUvSHDzTBu2xnGk8Ep8",
  "name": "left_click",
  "toolset_name": "computer",
  "input": { "coordinate": [512, 742] }
}
```

Whenever Claude wants to act on the desktop, the response's `stop_reason` is `tool_use`, and its `content` holds one or more blocks of this kind. Check for that stop reason, then collect every block with `"toolset_name": "computer"`.